**Q: New here. Thinking is supposedly on for Claude Haiku 5.5, yet I see no reasoning text in the response. Is it broken?**

Nothing is broken. Claude Haiku 5.5 runs adaptive thinking, its reasoning step before the reply, by default, but it also omits the thinking text from the response by default. Missing text therefore doesn't tell you that thinking was turned off.

To see something of the reasoning, use this setting in your Claude API request:

```json
"display": "summarized"
```

With `display: "summarized"`, Haiku 5.5 returns summaries of its thinking. Code that logs or shows reasoning to users needs to opt in this way, because without the setting there is no thinking text to show.